**I gave my tool a JSON Schema, so I assumed I could pass Claude's arguments straight to my function without checking them. Right?**

No. With Claude API tool use, your application should always validate the inputs Claude produces before it executes the tool, schema or not. The `input_schema` describes what the tool accepts, and your code should still check what arrived. For a `get_weather` tool, confirm that the required `location` is a string and that `unit`, if present, is `celsius` or `fahrenheit`.

Streaming gives a concrete reason. By default the API buffers and validates each tool-input parameter before streaming it, but setting `eager_input_streaming: true` on a tool turns that buffering off and changes the validation guarantee. Your own check belongs between receiving the call and running the function.